On-call attachments can't be changed with the Claude Tag API (beta, Claude Enterprise organizations only). An attachment links a Bundle, Claude Tag's named set of access, to a Slack channel or workspace. The restriction has two parts. The Bundle that belongs to an on-call setup can be neither attached nor detached by API. And in a channel or workspace that the on-call setup manages, the API can't change attachments.